Twelve people work at Marek's translation agency, and he wants all of them using Claude. He assumed that he would sign up for Claude Enterprise, multiply a per-person price by twelve, and have his yearly cost.

That calculation misses a floor. Claude Enterprise plans require a minimum of 20 seats, so a twelve-seat Enterprise plan isn't possible. A seat is the place in the plan that is assigned to one named individual.

If Marek chooses Enterprise, his estimate has to start from 20 seats rather than his headcount of twelve. On usage-based Enterprise plans, each of those is an Enterprise seat, priced per user per month and billed annually, which includes Claude on web, desktop and mobile plus Claude Code.